**An answer needed mid-call**

Halfway through a video call, a prospect tells Mei, an inside sales rep, that a rival offers "enterprise-grade" protection. She scrolls through a long document while the silence stretches.

A battlecard created by Claude is structured for quick reference during sales calls. Its center can be split into tabbed sections:

- **Vulnerabilities:** the competitor's weak points, with questions that expose them.
- **Talk tracks:** exact wording to use.
- **Discovery questions:** questions to put to the prospect.
- **Objections:** the objection, what to say, and proof points to reference.
- **Positioning:** how to reframe claims, such as "enterprise-grade" → operational excellence.

A sidebar can carry red flags for when to walk away from a deal (no timeline, purely feature-driven decisions, zero incumbent dissatisfaction) and win metrics. Mei asks Claude to build a card in this layout from her team's CRM deal notes.